**What should I have ready before running the per-deal setup in claude-for-legal's corporate-legal plugin?**

The `--new-deal` interview of the cold-start-interview skill asks for eight things. It starts with the deal code name and the side you are on, buy-side or sell-side, which may differ from your house default. It then asks for the target or acquirer name, the location of the VDR (virtual data room) as a folder path or URL, and the deal lead's name. The signing date and close date are requested if known. The last two items are any threshold differences specific to this deal, and the outside counsel firm along with its lead contact for the deal. This setup applies to the plugin's M&A module only.